**`access_mode` and `previous_access_mode` in GitHub access changes**

`access_mode` appears in each `github_access_changes` entry of a `ccr_agent_proxy_profile_updated` activity in the Claude Compliance API feed (`GET /v1/compliance/activities`). It states how a Claude Code agent proxy profile, a bundle of access policy, is granted GitHub repository access after the update. The value "none" means no access, and "list" means access restricted to an explicit repository list. The value "all" is legacy: it belongs to policies created before per-repository grants were required and can no longer be assigned. `previous_access_mode` gives the earlier mode and is present only when the mode changed.